When an employee's record changes in a hotel group's HR system, a webhook fires, and a developer must turn each event into an action in Claude Enterprise (claude.ai). The five member endpoints of the Admin API cover the cases:

- `GET /v1/organizations/users` lists members or looks one up by email.
- `GET /v1/organizations/users/{user_id}` reads one member.
- `POST /v1/organizations/users/{user_id}` changes the member's role.
- `DELETE /v1/organizations/users/{user_id}` removes the member.
- `POST /v1/organizations/users/{user_id}/sign_out`, in beta, signs the member out everywhere without removing them.

A departure event becomes an email lookup followed by `DELETE`; a lost-laptop event becomes a sign-out. The Enterprise Admin API key needs `read:members` for reads and `write:members` for writes. Only `user` and `managed` roles can be assigned, `managed` also requires `write:rbac_groups`, and members with administrative roles cannot be modified or removed this way.